The `read:compliance_org_data` scope goes on a Compliance Access Key, created in claude.ai, and allows reads of organizations, roles, groups, and effective organization settings through the Compliance API. Groups are included, but their members are not. The group member endpoints belong to a different scope, `read:compliance_user_data`. A Console Admin API key can't carry either scope and receives a 403 from these endpoints.